**Q: Every result event in Claude Managed Agents points back to its call with `tool_use_id`, right? My Python matcher misses some of them.**

Not every one, which explains the misses. The linking field depends on the event type:

| Event | Field with the call's ID |
|---|---|
| `agent.tool_result` | `tool_use_id` |
| `user.tool_result` | `tool_use_id` |
| `agent.mcp_tool_result` | `mcp_tool_use_id` |
| `user.custom_tool_result` | `custom_tool_use_id` |

Branch on `event.type` and read the matching field. Confirmations are simpler than results. A `user.tool_confirmation`, the event that allows or denies a call, always uses `tool_use_id`, whether the call arrived as `agent.tool_use`, `agent.mcp_tool_use` or `agent.custom_tool_use`. So for one custom tool call you confirm with `tool_use_id` and later send the result with `custom_tool_use_id`, both set to the tool-use event's `id`.